The Admin API for project tags, a beta feature, needs no activation in a Claude Enterprise organization that is eligible for it. Project tags are labels on claude.ai projects, such as `cost_code` set to `CC-4410`, that classify usage and cost in reports. Once an organization is eligible, it has access with nothing to turn on. Setup work of another kind remains: an organization owner creates each tag key (the category, such as `cost_code`) on the tags page in claude.ai before values are set on projects.